**Some of our research requests have three sub-questions and some have sixty. How should the lead's prompt handle both in Claude Managed Agents?**

Cover both cases in the lead's `system` prompt. In the research pattern for multiagent sessions (beta), the prompt names the worker, "Web researcher", and tells the lead to delegate every independent, reading-heavy question to it. Each spawn gets one self-contained task, and several run in parallel. For the large requests, a second sentence says to start a workflow run once there are more questions than a few spawns can cover. The delegation part, as a Python SDK argument:

```python
system="Plan the work. Delegate each independent, reading-heavy question to Web researcher, one self-contained task per spawn, several in parallel. When there are more questions than a few spawns can cover, start a workflow run that gives each to Web researcher."
```